A real-estate listing assistant on claude-fable-5-1 was told mid-chat to keep descriptions under 80 words. That rule was summarized away, and the developer needs to know where to repeat it without disturbing the reasoning in recent turns.

After Claude API compaction (beta, header `compact-2026-09-04`), an instruction, an effort level or a tool change can be restated in a `role: "system"` message. The next request's `messages` follow this order:

1. The compaction block.
2. The kept turns (those retained after the block), if there are any.
3. The new `user` message.
4. The `role: "system"` message with the change.

The last two entries look like this:

```json
[
  {"role": "user", "content": "Write the listing for the lake house."},
  {"role": "system", "content": "Keep descriptions under 80 words."}
]
```

On later requests these entries stay as they are, and new turns go after the system message.